Back from a long meeting, a mobile app engineer needs to work out where each of her coding tasks stands without opening every conversation in turn. Agent view, the session list that Anthropic added to Claude Code on May 11, 2026, puts that information in rows. Each row carries four things: the session itself, whether it needs her input, the contents of its last response, and when she last interacted with it. Reading down the list, she can find the sessions that are held up on her, see what each one said most recently, and notice which she has left alone the longest. She opens the list by running `claude agents` in the terminal or by pressing the left arrow from any session.